SOC 2, third-party audits and bias testing results are what Claude is told to look for when asking whether a vendor AI contract gives the customer any audit rights. Two neighbouring questions also concern oversight: whether the customer may require human review of outputs in specific cases or appeal or dispute an AI decision, and by what means and on what timing it learns of a failure, a compromise or systematic errors in the AI system. All three appear in vendor-ai-review, a skill from Anthropic's claude-for-legal repository.